**Q: We've got a big offline job to run, our org is under Legacy ZDR, and the target workspace has human review off. How should we send the requests?**

Not as a batch from that workspace. An organization with a Legacy Zero Data Retention (ZDR) arrangement can't use the Batch API in a workspace where Anthropic Human Review is off. Moving the workspace to Enterprise Frontier Safeguards doesn't lift the restriction.

You have two routes on Claude Platform: send the requests through the Messages API, or submit the batches from a workspace that has Anthropic Human Review on. Anthropic stores batches whichever way review is set.

The restriction is specific to Legacy ZDR. Organizations without that arrangement can use the Batch API with review off.